"Prompting Claude Fable 5.2" is Anthropic's prompt engineering guide for the model with ID `claude-fable-5-2`. It covers two subjects: the behavioral differences of Claude Fable 5.2 and the prompting patterns specific to it. Developers writing prompts for the model's typical uses, such as agent sessions that run for hours or multistep deep research, can consult it on the Claude Platform documentation site.